A game studio is installing a pinned version of its agent stack to automate build triage on Google Kubernetes Engine (GKE). A colleague proposes letting the cluster move to the newest GKE version and rolling it back if something goes wrong.

That plan fails for self-hosted Claude Managed Agents release 0.16.0. Anyone installing 0.16.0 on GKE should stay on GKE 1.35 and hold automatic upgrades, because GKE can't move a cluster back to an earlier minor version. Once the cluster has left 1.35, there is no rollback to it.

The studio also needs a recent enough 1.35 build. The Agent Sandbox add-on, GKE's form of the Agent Sandbox controller that the install requires, needs at least 1.35.2-gke.1269000. So for 0.16.0 the cluster sits on that build or a later 1.35 one, with upgrades held.